The team behind a tutoring app glues streamed text fragments into one string with `.=`. Now they also need to know why each answer stopped, how many tokens it used, and what input Claude produced for a tool call. Their string holds none of that.

The Claude PHP SDK has a class for this job: `Anthropic\Lib\Streaming\MessageAccumulator`. It takes the events of a stream and builds the complete message, including parsed tool input, the stop reason and usage. It should replace hand-written code that joins deltas, the incremental fragments that a stream delivers.

```php
use Anthropic\Lib\Streaming\MessageAccumulator;

// $stream comes from $client->messages->createStream(...)
$accumulator = MessageAccumulator::forMessages();
foreach ($stream as $event) {
    $accumulator->accumulate($event);
}
if (!$accumulator->isComplete()) {
    throw new RuntimeException('The stream ended early');
}
$message = $accumulator->message();
```

The tutoring app can then read everything it needs from `$message`.